Rosa, an IT administrator at a logistics firm, gets a screenshot from a dispatcher. Claude answered his mention in Slack with "This channel is shared across multiple workspaces, and Claude can't verify whether it includes guests, so Claude can't respond here." She assumes sharing itself is forbidden.

The wording misleads her. In Claude Tag, where members mention @Claude in Slack, this message comes from the guest check, not from workspace sharing. **How should Claude work in channels with guests** is set to **Restrict**, the default, for the channel's scope, and Claude can't verify who the members are. The most common cause is a channel shared across an Enterprise Grid organization.

Rosa can view the setting at `claude.ai/admin-settings/claude-tag`: open the **Channels** tab under **Claude's access**, select the channel, its workspace, or **Slack**, and open the **Advanced** tab.